Prefill latency is the time spent processing the input context on a turn, and it scales with context length. For an agent built on the Claude API, this means that letting tool results accumulate without context management has a recurring cost: every turn pays to process the full accumulated context. The Claude Cookbook's context engineering notebook (March 20, 2026) makes this point about a baseline research agent whose context reached 335,279 tokens.